**I moved our Claude API app from Claude Sonnet 5.5 to Claude Sonnet 5.6 and kept the same effort setting. Should it behave the same, and how do I control reasoning cost now?**

Don't assume it will. The effort parameter (`output_config.effort` in the Messages API) sets how many tokens Claude spends on a response, and Claude Sonnet 5.6 calibrates its levels differently from Claude Sonnet 5.5. Retest your level on your own tasks.

The default moved as well. Claude Sonnet 5.6 defaults to `medium`, one step below the default of earlier Sonnet models that support effort.

As for cost, Claude Sonnet 5.6 always runs with adaptive thinking on. That leaves effort as your main way to decide how much the model thinks and how much each request costs.